Some teams make frequent commits while others save their changes for large batches, so a commit total depends on team habits. For that reason, Kashyap Coimbatore Murali's Claude Code ROI guide assigns only medium reliability to the count of commits made with Claude's help when it is read as a productivity signal. In Claude Code telemetry, the metric that records this number is `claude_code.commit.count`.